Putting an upload's `job_id` into Canva autofill data, without waiting for the upload to complete, produces a placeholder landscape where the product photo should be. The field needs `asset.id`, which is read from the response once the upload job succeeds:

```
POST /v1/asset-uploads
GET /v1/asset-uploads/{job_id}
```

Polling the second endpoint continues until `status == "success"`. That exact `asset.id` goes into the image field, and all image fields are checked for a confirmed one before `POST /autofills` is called. Claude is given these steps by canva-creator, a skill in Anthropic's small-business plugin.